Law&Company, which runs the Claude-powered AI legal assistant SuperLawyer, secured an exclusive supply contract with Park Young Sa to enhance its AI capabilities. Anthropic's case study describes Park Young Sa as South Korea's leading legal publishing house and says the partnership will improve response quality and reliability by drawing on expert legal content. Law&Company also implemented a citation appropriateness evaluation feature to mitigate AI hallucination.